# Checklist: setting up a project that installs Claude Code or the Agent SDK

Three changes in Claude Code 2.1.346 (December 11, 2026) touch project setup. Two concern the sandbox, which restricts the commands that Claude Code runs, and one concerns npm 12.

**1. Install dependencies outside the sandbox (macOS and Linux).** The release changed the sandbox to keep Claude Code's own program read-only. If your project installs Claude Code or the Agent SDK, run the install outside the sandbox:

```bash
npm ci
```

Updates to that package also belong outside the sandbox.

**2. Watch for status 126 (npm 12).** npm can skip Claude Code's install script. Version 2.1.346 improved that case: `claude` exits with status 126, and the error message gives the command that fixes the problem. Run the command it shows, then confirm that the program starts:

```bash
claude --version
```

**3. Allow nested repositories if setup needs them (macOS).** Some setups clone another git repository into the project folder or create a new one there. For sandboxed commands to do that, turn on `sandbox.allowNewRepositories`, which 2.1.346 added for macOS. It covers cloning and creating repositories inside your project.

The platform scope differs among these items. The read-only rule was released for both macOS and Linux, `sandbox.allowNewRepositories` for macOS, and the status 126 improvement for installs made with npm 12.